When a plugin marketplace's `marketplace.json` sits on a host that requires authentication, Claude Code can send HTTP headers along with the download. How you supply them depends on how long the values last. Values that you can list in advance go in a map called `headers` on the `url` marketplace source. Values that expire too quickly for that come from a command that prints them, which you set as `headersHelper`, a field that needs Claude Code v2.1.238 or newer.